`prependPlugins` in Claude Code managed settings removes the built-in guard when the list leaves out `sec-default@builtin`. An empty list is enough:

```json
{
  "prependPlugins": []
}
```

Hooks from users' mods (plugins that run code inside Claude Code) then run on the events the guard passed over. The whole guard is lost, not only those event limits: a user's mod can do what the guard otherwise stops, and the guard's options, such as `allowManagedModsOnly`, don't apply.